**Going back and forth on markup**

A freelance illustrator, Amara, has received a licensing contract as a PDF. She expects to change her mind about the comments as she reads, so she wants to see suggested notes, discuss them, and revise them over a few rounds before anything goes to the publisher.

The `/annotate` command in the PDF Viewer plugin for Claude is built around that cycle. Its description reads: "Collaboratively annotate a PDF — propose markup, review together, iterate".

```
/annotate
```

The work has three stages. Markup is proposed, it is reviewed together, and then it is iterated on, which means revised in further passes. This suits Amara because the first set of notes is a proposal that she can review and change. The plugin provides a live interactive viewer for this, and when she is satisfied she can download the annotated copy.